The target ID identifies a Bundle target, the Claude Tag API's record of one Bundle attached to one Slack channel or Slack workspace. The ID is opaque and is never the channel's or workspace's own ID. It is also stable: a given Bundle and a given channel or workspace always produce the same target ID, including after a detach followed by a new attach. The API is in beta for Claude Enterprise organizations only.